Devin has just joined a manufacturer as a staff accountant and wants to know what lands on his desk right after the month ends, and what belongs to colleagues the next day.

The typical 5-day close calendar in the close-management skill of Anthropic's finance plugin counts days from T+1, the first business day after month-end. T+1 covers cash entries, payroll, accounts payable (AP) accruals, depreciation, prepaid amortization and intercompany posting. Staff accountants and payroll are responsible, so this is Devin's day.

T+2 covers revenue recognition, the remaining accruals, subledger reconciliations for accounts receivable (AR), AP and fixed assets (FA), and foreign exchange (FX) revaluation. The revenue accountant, AP/AR and treasury are responsible. The order reflects the skill's dependency map, where the AP subledger reconciliation needs all AP entries and accruals first. The skill offers no financial advice; qualified financial professionals should review close activities.